An escape-room franchise generates hint text with Claude in bulk, and its developer writes the progress check from instinct as `Get(ctx, id)`. There are no options to pass, so a third argument seems pointless, yet the Go build fails.

The Go SDK's Message Batches API methods expect a params struct after the batch ID, even when that struct is empty. The context and the ID alone are not a valid call. Each method has its own struct type:

```go
batch, err := client.Messages.Batches.Get(ctx, id, anthropic.MessageBatchGetParams{})
if err != nil {
    log.Fatal(err)
}

stream := client.Messages.Batches.ResultsStreaming(ctx, batch.ID, anthropic.MessageBatchResultsParams{})
defer stream.Close()
```

`Get` takes `anthropic.MessageBatchGetParams{}` and `ResultsStreaming` takes `anthropic.MessageBatchResultsParams{}`. Stopping a batch follows the same pattern: `Cancel(ctx, batch.ID, anthropic.MessageBatchCancelParams{})`.